**I'd rather not write retry code for refused Claude API requests. What ready-made choices exist, and is either one out of beta?**

There are two, and both are in beta. Each one performs fallback, meaning the refused request goes to another model. They differ in where the retry happens.

| Option | How it works | Limit |
| --- | --- | --- |
| Server-side fallback | The API retries inside one request | You can name only permitted models |
| Client-side fallback | One setting on the SDK client | Each retry is another request |

Choose server-side fallback when you want the API to do the retrying within a single call. Choose client-side fallback when you already use the SDK and want to configure it once on the client. If you need custom logic, you can write your own retry.